**Host problems that break a preinstalled Claude installation**

A build made for the wrong processor or C library can stop preinstalled Claude programs from passing their startup check on an SSH host. So can a host application allowlist that hasn't yet trusted the file, a file that the SSH user is unable to run, a file or parent folder outside the conditions set for installed files, or a Claude Code file whose name and reported version disagree. On a device where `sshHostProgramsPreinstalled` is on, Claude Desktop reports such problems with the card `Ask your admin to check Claude’s installation on <host>`.